A parser for Claude Managed Agents session events can rely on three fields in anything that is persisted: an identifier, an event type and an ISO 8601 time set when processing finishes. Their names are `id`, `type` and `processed_at`. The guarantee is for persisted events only. Stream-only previews carry just the `id` of the event being previewed, and those previews are `event_start` and `event_delta`.